**Q: Building the UI for an MCP client. For prompt arguments, which field do I render as the label, and is the rule the same for tools?**

For a `PromptArgument` (an argument a prompt can accept) in the MCP 2026-07-28 schema, render `title` when it exists. That optional field is intended for UI and end-user contexts, and it should read clearly even to someone who doesn't know the domain's terminology. If the server didn't supply `title`, display `name`.

Tools differ in one respect. For a `Tool` with no `title`, `annotations.title` takes precedence over `name` if it is present. Prompt arguments have no such middle step, so their order is simply `title`, then `name`.